A build engineer named Henrik times his scripted coding runs closely. After an update he spots a pause of several seconds before the first helper agent begins, longer than the brief one he sees when working interactively.

The pause fits a change in Claude Code 2.1.327. The first subagent (helper agent) on a model now waits for that model's settings from Anthropic instead of starting without them. The wait is up to 1.5 seconds, or up to 10 seconds in `claude -p`, the non-interactive mode that Henrik's scripts use. Those figures are upper limits, and the wait applies to the first subagent on a model.

The same release added another wait. Restarted background subagents, and turns that start by themselves, now wait for plugins to load. If Henrik uses plugins, those two kinds of work hold off until loading finishes.